Telling where synchronous input gathering stops and task execution starts comes down to two markers in the MCP Tasks Extension. A response whose `resultType` is anything but `"input_required"` closes the multi round-trip request (MRTR) phase and consumes that phase's `inputRequests` keys. A `CreateTaskResult` opens the task phase, which tracks a separate set of `inputRequests` keys. This boundary is defined in SEP-2663 of the Model Context Protocol, created 2026-04-27 and now kept in Final status as a historical record rather than the current specification.